**Q: I assumed I had to paste my full CREATE TABLE statements or convert everything to JSON before Claude could write SQL for my database. Is that right?**

Neither appears in the prompts of the Claude Cookbook guide "Text to SQL with Claude" (September 23, 2024). It describes its SQLite schema to `claude-sonnet-5-5` as plain text. Each table starts with a line `Table: <table name>`, followed by one ` - column (TYPE)` line per column, and a blank line separates the tables:

```text
Table: departments
 - id (INTEGER)
 - name (TEXT)
 - location (TEXT)

Table: employees
 - id (INTEGER)
 - name (TEXT)
 - age (INTEGER)
 - department_id (INTEGER)
 - salary (REAL)
 - hire_date (DATE)
```

The guide builds this text in Python and places it inside `<schema>` tags in the prompt.